Arjun supports two teams that report different trouble with Claude Code plugins. One team's install was refused outright. The other team's install finished, but the plugin never loads. Both plugins rely on a plugin from another marketplace.

The shared cause is that the other marketplace is missing from `allowCrossMarketplaceDependenciesOn`, the allowlist in the `marketplace.json` of the marketplace hosting the plugin being installed. The symptom depends on where the dependency is declared. If it is in the marketplace entry, `claude plugin install` refuses, names the field to set, and prints a message containing text like this:

```
Dependency "audit-logger@your-shared-marketplace" (required by deploy-kit@your-marketplace) is in marketplace "your-shared-marketplace", which is not in the allowlist
```

If it is in `plugin.json`, the install completes without the dependency and the plugin then fails to load. Arjun can have the marketplace added to the allowlist, or have users install the dependency first at the same scope.